**The four-fiscal-year rule in the S&P Global tear-sheet skill**

The S&P Global tear-sheet skill (anthropics/financial-services) instructs Claude to always pull 4 fiscal years of financial data, even though a tear sheet displays only 3. The fourth, earliest year is needed to compute year-over-year (YoY) revenue growth for the first displayed year. If it is missing, that year's growth rate shows "N/A", which the skill says "looks like missing data, not a design choice."